**Review: a draft session proposal for the MCP Enterprise IG**

A colleague drafted this proposal for the Enterprise Interest Group (Enterprise IG), the Model Context Protocol (MCP) community group that gathers enterprise deployment requirements:

> 1. Demo of our company's MCP hosting product.
> 2. How to keep sticky sessions working across regions.
> 3. Our proposed protocol change for token exchange.
> 4. Trouble rolling out one server to many different clients and tenants.

**Item 1: remove.** Enterprise IG sessions are protocol-focused and vendor-neutral, and the group is not a venue for product pitches or vendor-specific marketing. You attend as a practitioner sharing deployment experience and requirements, not as a representative promoting a commercial solution. Present what you learned from deploying MCP instead.

**Item 2: reframe.** The stateless protocol core of the 2026-07-28 release enables horizontal scaling without sticky sessions. The group's scalability and resilience work on regions and availability zones now looks at failover, load distribution and reliability for mission-critical deployments. Build the item around those.

**Item 3: restate as a requirement.** On-Behalf-Of (OBO) token exchange flows are in scope, as are identity provider (IdP) integration (SSO, SAML, OIDC), token lifecycle management and fine-grained authorization through Rich Authorization Requests. The Enterprise IG gathers these requirements to inform the Authorization IG and related SEPs (MCP specification proposals). It does not propose auth protocol changes itself.

**Item 4: keep.** This matches configuration portability and deployment, which covers deploying MCP servers across heterogeneous client environments, multi-tenant configuration patterns and enterprise-scale rollout practices.